**Q: Every marketed Level 2 drug gets a full paragraph in an asset-comps map, even old generics, correct?**

Not all of them. The asset-comps synthesis phase (anthropics/life-sciences) defines minor standard-of-care drugs as marketed Level 2 drugs that are present only as baseline standard of care, such as older generics, and that the subject asset, the drug being mapped, is unlikely to be compared with or to replace. Each of these gets one bullet of 1-2 sentences under "Other programs", in place of a paragraph and a category table row. The usual first treatment also keeps its row in the Main rivals table. When it is unclear whether a drug counts as minor, Claude is told to write the paragraph.